**What runs inside a dev container with Claude Code**

A dev container setup splits work between your editor and a Docker container. Browsing and editing files happens in the editor as usual. The integrated terminal, language servers, build tools and Claude Code all run inside the container and not on the host. Your repository on the host is bind-mounted into the container, where it serves as the workspace. Because Claude Code sits alongside the rest of the project's toolchain, it sees the same files, dependencies and tools that the toolchain does.